An IT administrator at a factory finds that the plant network blocks the address serving the video script for a remote-inspection tool. She asks whether the file could be served from the company's own web server.

The tool uses the Zoom Video SDK for web, delivered from the `source.zoom.us` CDN. The Video SDK troubleshooting guide in the partner-built Zoom plugin for Claude (anthropics/knowledge-work-plugins) suggests mirroring or self-hosting a fallback copy when that CDN is blocked. It sets two conditions: doing so must be permitted, and the copy's version must be kept in sync with the targeted SDK.

Its example downloads the script with curl:

```bash
curl "https://source.zoom.us/videosdk/zoom-video-2.3.12.min.js" -o public/js/zoom-video-sdk.min.js
```

The page then loads the local file with a script tag:

```html
<script src="js/zoom-video-sdk.min.js"></script>
```